**A self-hosted gateway from Anthropic with SSO and OTLP telemetry**

An organization choosing a gateway to sit between Claude Code and its model provider can use a third-party product or Anthropic's own offering. Anthropic's option is self-hosted, lets people sign in through SSO (single sign-on), and provides OTLP telemetry. Its name is Claude apps gateway, and it is distinct from other LLM gateways that an organization may already operate.